Who added a Connector (a remote MCP server), where it came from and how it is restricted can all be read from one Claude API object. Identity comes from `id`, `name`, `url` and `type` (always `connector`); history from `created_at`, `created_by`, `updated_at` and `updated_by`; provenance from `installation_source` and `directory_connector`; settings from `enabled`, `managed_auth` and `tool_policies`. These fields make up each entry of `data` returned by List Connectors, `GET /v1/organizations/connectors`. That beta endpoint is restricted to Claude Enterprise organizations, leaving out Claude Console organizations and those with HIPAA readiness enabled.